Nothing happens after Luis opens a conversation for his kite-shop advisor: no reply arrives and his customer's question seems to have gone nowhere. He had been looking for a place to put the question in the creation call, since the Claude Agent SDK's TypeScript `query(...)` takes a `prompt`.

In Claude Managed Agents (beta), the counterpart of `query(...)` and of Python's `async with ClaudeSDKClient(...)` is `client.beta.sessions.create(...)` (`POST /v1/sessions`, or `ant beta:sessions create`). In the Python pattern below, that call carries the agent and the environment, and the prompt follows as a separate `user.message` event:

```python
session = client.beta.sessions.create(
    agent={"type": "agent", "id": agent.id, "version": agent.version},
    environment_id=environment.id,
)

with client.beta.sessions.events.stream(session.id) as stream:
    client.beta.sessions.events.send(
        session.id,
        events=[
            {
                "type": "user.message",
                "content": [{"type": "text", "text": "What's the weather in Tokyo?"}],
            }
        ],
    )
```

Luis then reads the answer from `agent.message` events on `stream`.